Network requirements and configuration are two separate reference topics for MCP tunnels in Claude Enterprise. Network requirements deal with hostnames, ports, and forward proxy settings. Configuration deals with proxy settings and the values of the Helm chart. The word "proxy" appears in both, so the qualifier matters: forward proxy settings are listed with the hostnames and ports, while proxy settings are listed with the chart values.